Two conclusions seemed available after a prompt cleanup for a Claude-powered app failed to save money in one measured case, but only one held up. The cleanup had completely missed its pre-registered cost interval, and that result was firm. Saying that it raised cost was not supportable, because repeated runs of the unchanged incumbent configuration varied over a range that contained both cleanup results. That range, measured later, is the incumbent's identical-config cost spread.